A subagent in Claude Code reads files in its own context window and reports a summary back to the main conversation. Delegating research to one stops file reads from filling your main context while you explore a large codebase. A plain prompt is enough to request it:

```text
use a subagent to investigate how our auth system handles token refresh
```

Custom subagents can also be defined with their own tools and prompts.